A cloud account keeps its link in the Verification Portal for Claude Platform even when a refresh fails to confirm access. Perhaps someone took the access away, perhaps it was never configured, or perhaps it was configured in a form that the portal has stopped accepting. Until you grant it again, the AWS account, Google Cloud project or Azure subscription stays linked. The refresh reports this condition as “Couldn’t verify access”.